**Context first, then thinking, then test cases**

Before writing any test values, Claude is told what the situation is and instructed to reason at two levels: about what each placeholder requires on its own, and about the user's entire prompt template. Only after that does the prompt ask for output. This ordering appears in both data-generation templates of Anthropic's synthetic test data notebook (Claude Cookbook, August 16, 2024), whether or not the user supplied example values.